**Lowest effort to save money in Claude Code?**

*Tight budget. Can I leave Claude Code on low effort for everything?*

That can end up costing more. Effort is the setting that tells the model how many resources to spend on a task. If the level is too low for what you asked, the model will likely stop early and hand back unfinished work. Read that as a sign that the request was more complex than the effort you allowed. You then have to work out where the model left off and prompt it again so that it continues, and those extra rounds can add up to a higher cost than choosing the right effort level at the start.